A developer maintains a tax-question assistant that caps the model's reasoning at a fixed number of tokens per request. After she changes the model ID to `claude-sonnet-5-6`, every Messages API call fails before returning an answer.

The cause is the thinking budget. Claude Sonnet 5.6 rejects any request shaped like `thinking: {"type": "enabled", "budget_tokens": N}` with a 400 error that reads:

```text
"thinking.type.enabled" is not supported for this model. Use "thinking.type.adaptive" and "output_config.effort" to control thinking behavior.
```

The message names the fix. Claude Sonnet 5.6 accepts only adaptive thinking, in which the model determines when and how much to think. She drops `budget_tokens`, sets the thinking type to `"adaptive"`, and uses `output_config.effort`, the only request parameter that controls how much Claude Sonnet 5.6 thinks.